**When Claude finds a tool through tool search, where does that tool's definition end up in the prompt? I'm asking because of caching.**

It goes into the conversation history, not the prefix. In the Claude API, a tool marked with `defer_loading` is left out of the system-prompt prefix from the start. Once the model discovers it through tool search, the definition is appended inline as a `tool_reference` block among the messages.

That placement is what matters for prompt caching. The cache depends on the prefix staying the same, and discovering a deferred tool doesn't touch the prefix, so the cache is preserved. Compare this with modifying the tool definitions themselves, which invalidates the entire cache: tools, system and messages.